**What has to pass before Claude Code replaces text in a file**

A path covered by a `Read` deny rule is rejected first, even when Claude only wants to create a new file there. For any other path, Claude Code applies a text replacement only after three checks succeed: the read-before-edit check, the match check (the text to replace is present exactly as written), and the uniqueness check. The built-in tool that works this way is `Edit`, which substitutes `new_string` for `old_string` using exact string replacement.